The `subscriptions/listen` request in the Model Context Protocol (MCP) 2026-07-28 specification replaces the previous HTTP GET endpoint. A client sends it to open a long-lived channel for notifications that fall outside any specific request. The request also ensures consistent behavior between the two transports, HTTP and STDIO. Its schema type is `SubscriptionsListenRequest`.